A community manager at a software training firm answers the same questions from developers again and again as they connect internal tools to Zoom. She would like a list of the problems that people run into most often.

The partner-built Zoom plugin in Anthropic's knowledge-work-plugins GitHub repository has such a list. Its rest-api skill includes a troubleshooting file titled "Forum-Derived Top Questions (REST API)", a checklist of the most common forum questions for Zoom REST API integrations. The path is:

```
partner-built/zoom-plugin/skills/rest-api/troubleshooting/forum-top-questions.md
```

The checklist opens with fast routing questions to ask first. It then covers four topics: the "Invalid access token" and "does not contain scopes" errors, Server-to-Server OAuth migration, webhooks, and recordings and transcripts. The plugin itself is a Claude plugin for planning, building, and debugging Zoom integrations.